Two similar but distinct sets of rules apply to a tool schema that the Anthropic Java SDK derives from a class. One is the subset of JSON Schema that the Claude API supports. The other is the SDK's local check in the beta `addTool()` method, which resembles that subset but differs from it and refuses `pattern` and `default`, for instance. The choice is made per tool: to leave one tool's schema to the API, add `JsonSchemaLocalValidation.NO` from `com.anthropic.core`.

```java
import com.anthropic.core.JsonSchemaLocalValidation;
import com.anthropic.models.beta.messages.MessageCreateParams;

static class GetTime { public String city; }
static class GetWeather { public String location; }

MessageCreateParams.builder()
    .addTool(GetTime.class)                                   // checked locally
    .addTool(GetWeather.class, JsonSchemaLocalValidation.NO); // left to the API
```